Something changed between two revisions of a design agency's add-on, and Tomás wants the actual content of the older one so he can compare them. His Rust script fetches that revision's record, but he is after what is inside it.

The Anthropic Rust SDK has a separate method for a plugin version's content: `download(VersionDownloadParams)` on the beta resource `client.beta().organization().plugins().versions()`. It sends `GET /v1/organizations/plugins/{plugin_id}/versions/{version}/content`, so the path names both the plugin and the version. Awaiting it returns a `ByteStream`. That differs from `retrieve(VersionRetrieveParams)` on the same resource, whose path lacks the `/content` suffix and which returns a `BetaPluginVersion`.

```rust
// params: VersionDownloadParams
// returns ByteStream
client.beta().organization().plugins().versions().download(params).await
```